`IMESSAGE_APPEND_SIGNATURE` controls whether the Claude Code iMessage plugin signs the messages it sends. The environment variable defaults to `true`, in which case the plugin appends `\nSent by Claude` (a newline followed by the words "Sent by Claude") to outbound messages. Setting the variable to `false` disables the signature.